**Glossary: the identifiers attached to an Agent Skill**

Agent Skills on the Claude API are folders of instructions, scripts and resources that run through the code execution tool. One Skill carries several labels, and each is used in a different place.

**Skill ID.** The value given as `skill_id` in the Messages API `container` parameter. Anthropic's pre-built Skills use short IDs such as `xlsx` and `pptx`. A custom Skill gets an ID like `skill_01AbCdEfGhIjKlMnOpQrStUv`, returned in the Python SDK as the `.id` of `client.skills.create(files=files_from_dir(path))`.

**Custom version ID.** An auto-generated string such as `skver_01AbCdEfGhIjKlMnOpQrStUv`. In Python it is the `.id` of the object returned by `client.skills.versions.create(skill_id=..., files=...)`, which adds a version to a Skill that already exists. Both calls return an `.id`, so check which call produced the one you stored.

**Anthropic version.** A date-format value, for example `20251013`. Anthropic publishes new versions of its pre-built Skills as it updates them, so a request that has to behave consistently should state an exact date version. Version values are always strings, so write `"20251013"` in quotes in JSON or YAML.

**`"latest"`.** A `version` value that selects the most recent version.

**Directory name.** The folder in the code execution container where the Skill's files land, following the pattern `/skills/{skill-name}/`. It comes from the Skill's name and never from the `skill_01...` ID. The PowerPoint Skill sits at `/skills/pptx/`, and a custom Skill whose `SKILL.md` frontmatter says `name: quarterly-report` sits at `/skills/quarterly-report/`.